A general counsel has ten minutes before a release meeting and a license review to read. She wants to know where the conclusion sits and where to find who must approve.

The memo produced by the `oss-review` skill in Anthropic's `ip-legal` plugin (repository anthropics/claude-for-legal) follows a fixed order:

1. the work-product header
2. the bottom line
3. top-of-memo flags
4. per-package blocks, grouped by severity
5. a jurisdiction note
6. an outbound check, if applicable
7. approval routing

She will find the conclusion right after the header, followed by the flags. Details on individual dependencies sit in the per-package blocks. The outbound check concerns code the team is preparing to open-source, so it appears only when applicable. Approval routing comes last, which is where she looks for the sign-off path.